To get rust-analyzer installed by the recommended route, add it as a component through rustup:

```bash
rustup component add rust-analyzer
```

This recommendation comes from the README of rust-analyzer-lsp, the Claude Code plugin that provides a Rust language server for code intelligence and analysis. The README, in Anthropic's GitHub repository anthropics/claude-plugins-official, puts the rustup method first and labels it "Via rustup (recommended)".